**Finding the TRES category for accounting and processing questions**

Syncing TRES Finance data to NetSuite, Xero or QuickBooks is a matter of ERP Integration. Price sources, stablecoin pegging and swap alignment sit under Pricing. Detecting and matching transfers among an org's own wallets belongs to Internal Transfers. The schedule, priority, stuck detection and sync hours of automatic data processing come under Commit Pipeline. Gain and loss methods such as FIFO or LIFO, per-wallet versus org-wide calculation, and impairment are Cost Basis. These groupings are from the `tres-settings-management` skill in the TRES Finance plugin for Claude Code.